A request such as "Find nearby parks for jogging" depends on knowing where the person is. On an Android device, Claude asks for access to the location when that permission hasn't been given yet, then bases its recommendations for places and services on it. The feature responsible is Claude's location tool, which is currently unavailable to anyone on a Team or Enterprise plan.